**The `refresh` hash of an `mcp_oauth` credential (Managed Agents, Ruby SDK)**

`refresh` is nested inside the `auth` hash of an `mcp_oauth` credential, which is an OAuth credential for an MCP server kept in a Claude Managed Agents vault. In the Slack example for `client.beta.vaults.credentials.create`, it has five keys: `token_endpoint`, `client_id`, `scope`, `refresh_token` and `token_endpoint_auth`. The last is itself a hash with a `type` and a `client_secret`.

```ruby
refresh: {
  token_endpoint: "https://slack.com/api/oauth.v2.access",
  client_id: "1234567890.0987654321",
  scope: "channels:read chat:write",
  refresh_token: "xoxe-1-...",
  token_endpoint_auth: {
    type: "client_secret_post",
    client_secret: "abc123..."
  }
}
```